**Monitoring spec: four counters for a JSON-output service**

A dashboard that tracks only HTTP status codes will miss failures in a service that calls Claude Opus 5.6 or Claude Sonnet 5.6 with structured outputs, the Claude API feature that holds a reply (`output_config.format`) or tool inputs (`strict: true`) to a JSON schema. This spec adds four counters.

**Counter 1: `schema_enforcement_failed`.** These two models report this `stop_reason` when their output never matches the schema. The status is 200 and the request is billed, so it belongs in the cost report too. The payload is unusable: `content` can be empty, the JSON can be cut short, and none of its tool calls may run. Increment the counter from the `stop_reason` field and not from an exception handler, because the Claude SDKs neither raise an API error for this outcome nor retry it.

**Counter 2: the same value in batch results.** The Batches API marks such a request `succeeded`. Counting result statuses therefore overstates the success rate, and each result's `stop_reason` has to be read.

**Counter 3: `refusal`.** When Claude declines for safety reasons, the response has `stop_reason: "refusal"` and its output may not match the schema. Track it apart from counter 1, since it has a different cause.

**Counter 4: 429 and 529 responses, next to request latency.** A new schema incurs a one-time compilation cost, so a slow first request after a schema change is expected. Later requests with the same schema use a 24-hour cache. Claude Opus 5.6 and Claude Sonnet 5.6 are the exception: they can compile the same JSON output schema again on a later request, and compiling often can return a 429 or 529.